The ip-legal `cold-start-interview` skill from Anthropic's claude-for-legal repository seeds the plugin's portfolio register on one condition: the user shared a portfolio export or access to an IP management system. The register is written to:

```
~/.claude/plugins/config/claude-for-legal/ip-legal/portfolio.yaml
```

If the user shared nothing, the skill leaves a placeholder pointer, which the portfolio tracker can fill later.